A wrong holding, rule or line of reasoning, once copied into a law student's outline, makes that outline a false map, and a brief resting on a guess is worse than having none. Those two arguments explain why the case-brief skill in Anthropic's claude-for-legal law-student plugin chooses admitted doubt over invention. Where Claude might otherwise make up content, the skill directs it to err toward "I'm not sure — read it yourself".